**Q: We're staying on Claude Sonnet 4.6 for now. Can we still adopt `computer_toolset_20260801` for desktop control?**

No. Claude Sonnet 4.6 supports computer use (screenshot, mouse and keyboard control of a desktop) solely through the earlier `computer_20251124` tool version. Three other models are in the same position: Claude Opus 4.7, Claude Opus 4.6 and Claude Opus 4.5. Unlike the `computer_toolset_20260801` toolset, `computer_20251124` requires a beta header. Two computer use beta headers exist for the earlier tool versions: `computer-use-2025-11-24` and `computer-use-2025-01-24`. Keep this in mind for a later upgrade, because some models, such as Claude Opus 5.5 on the Claude API, reject earlier versions with a 400 error and accept only the toolset.